`401 Unauthorized` on a Claude in Microsoft Foundry request that uses Microsoft Entra ID calls for a look at the access token. Entra ID tokens travel in the `Authorization: Bearer {TOKEN}` header and typically expire after 1 hour. Confirm that the token being sent is valid and still within its lifetime, and obtain a new one from Entra ID if it is not. The Azure CLI can issue a token with `az account get-access-token`.